**`subscribe(handler, executor)`: the two-argument form**

`subscribe()` on an `AsyncStreamResponse` in the Anthropic Java SDK accepts a `java.util.concurrent.Executor` after the chunk callback. That executor then serves this one Claude API stream. Without the second argument, the SDK relies on a dedicated cached thread pool that belongs to the client, which keeps streaming from blocking the current thread.

```java
import java.util.concurrent.Executor;
import java.util.concurrent.Executors;

Executor executor = Executors.newFixedThreadPool(4);
client.async().messages().createStreaming(params).subscribe(
    chunk -> IO.println(chunk), executor
);
```